**Decision guide: what to change when a Claude support chatbot grows more complex**

The architecture of a customer support chatbot on the Claude API can evolve as the chatbot takes on more. Extra layers are not the first option to reach for, though. These questions help choose the next move.

**Are the prompts doing all that they can?** If they have not been optimized, start there. Prompt engineering is one of two lighter options to consider before you add layers to the architecture.

**Would more tools cover the missing functionality?** The other lighter option is adding tools to the prompt. These can include prompt chains, in which a task is split across linked prompts. Add them, then check whether the chatbot now does what is required.

**Are the tasks incredibly varied?** In that case, consider a separate intent classifier, a component that determines what the customer wants and routes the initial query accordingly. You build a decision tree: queries pass through the classifier and then go on to specialized conversations. Each of those conversations has its own system prompt and its own set of tools.

**Can the chat tolerate extra delay?** Routing through a classifier requires one additional call to Claude, and that call can increase latency. Weigh this before committing.

**Is the real complaint that long answers feel slow?** That calls for streaming rather than routing. With streaming, customers receive the answer progressively instead of waiting until all of it has been generated, which can raise engagement and satisfaction when responses may be lengthy.